An `errgroup` is what the Anthropic Go SDK tool runner (`client.Beta.Messages.NewToolRunner`) uses to execute tools in parallel. It comes into play when one message from Claude requests several tool calls. The calls run concurrently for better performance, context cancellation is handled properly, and the results are returned in the correct order.